Mei is a junior developer writing her first live-video screen for a property-viewing iPhone app that uses Zoom's Video SDK. She has pieces of code for setup, joining and reacting to other people, but she doesn't know which goes first.

The Video SDK iOS 5-Minute Preflight Runbook, from the Zoom plugin in Anthropic's knowledge-work-plugins repository, gives the lifecycle order to confirm:

1. Initialize the SDK client/context and register event listeners.
2. Generate or fetch the session token from the backend.
3. Join the session and establish media streams.
4. Handle participant, media and control events during the active session.

Listener registration belongs in step one, ahead of the token and the join. The runbook's decision tree names a listener binding or order issue as one possible cause of stuck media state, so Mei should check this sequence early.